`onUserVideoStatusChanged` is the callback in which a Zoom Video SDK for Windows app should subscribe to a remote user's video. The Zoom plugin's Windows API reference marks this as a critical timing rule and warns against doing it in `onUserJoin`, because video may not be ready yet when a user joins. This wrong version causes Error 2 (Internal_Error):

```cpp
void onUserJoin(IZoomVideoSDKUserHelper* helper, IVideoSDKVector<IZoomVideoSDKUser*>* userList) {
    for (int i = 0; i < userList->GetCount(); i++) {
        IZoomVideoSDKUser* user = userList->GetItem(i);
        // ERROR: Video may not be ready yet!
        user->GetVideoCanvas()->subscribeWithView(hwnd, aspect, resolution);
    }
}
```